**Writing multiline Claude Code prompts with Shift+Enter in tmux**

To make Shift+Enter add a line break instead of sending your message while Claude Code runs in tmux, both a config edit and a reconnect are required. After editing `~/.tmux.conf` and loading it with `tmux source-file ~/.tmux.conf`, you leave the tmux session by detaching, attach to it once more, and start Claude Code again. The edit itself turns on `extended-keys` and adds `xterm*:extkeys` to `terminal-features`:

```bash
set -s extended-keys on
set -as terminal-features 'xterm*:extkeys'
```

Ctrl+J, or `\` followed by Enter, adds a newline with no setup.